**No 400 error does not prove an unchanged history**

*My tests trimmed an early message in a Claude Fable 5.1 conversation and the Claude API answered normally. So the old thinking blocks are fine?*

You can't conclude that. The Claude API runs a prefix check on thinking blocks, and a block passes only while everything ahead of it is unchanged. That covers the system prompt, the tool list and every earlier message. Trimming an early message changes that prefix for the blocks that follow it. Failing the check might produce a 400 error, or it might not, so a successful response is no evidence that the blocks passed. Write your code to identify and handle both outcomes: the rejected request and the request that goes through despite the failure.